Three symptoms in PHP code trace back to one change in the Claude API SDK for API version `2026-10-21`. A signature like `function send(MessageParam $message)` throws a `TypeError`. An `instanceof MessageParam` test comes out false. "Call to undefined method" appears for `MessageParam::fromArray()` or `(new MessageParam())->withContent()`. The cause is that no object is a `MessageParam` any more. Move those method calls to a role class, which fills in `role`, and type the parameter with all three classes:

```php
function send(UserMessageParam|AssistantMessageParam|SystemMessageParam $message): void {}
```